A quality engineer has learned that her vendor hosts its own connector, and she expects a script to run. At Tier 1 of its access ladder, where a vendor-native or hosted MCP server already exists, the `custom-connector` skill in Anthropic's Claude for Manufacturing plugin tells Claude to give setup instructions specific to that system, never code, because nothing needs building. The instructions cover:

- where in the vendor's admin console to generate credentials, named exactly;
- what scope to request, which is read-only unless a write is genuinely needed;
- whether the customer's plan tier includes the MCP, and what to do if it doesn't;
- where to enter the credentials, with an explicit instruction not to paste them into the chat;
- a test call that proves it works, with real records shown back.

The customer's admin generates the credentials and enables the connector.